A text rubric, passed as `rubric: { type: "text", content }` on a Claude Managed Agents `user.define_outcome` event, gives the harness the criteria for grading each iteration of the agent's deliverable. The content can be a Markdown list in which every item is checkable. This TypeScript constant is a starter for a competitor-pricing report, meant to be tuned and then sent through the beta session events API.

```typescript
const STARTER_RUBRIC = `# Report rubric - starter, tune the criteria
- Output is a single \`report.md\` in /mnt/session/outputs/
- Every claim cites a source URL
- Includes a summary table with one row per competitor
- Prices are current as of the run date and each row says where it was read from
- No placeholder text, TODOs, or empty sections remain
`;
```